**Q: I've filled in my template with the 3-statement-model skill from Anthropic's financial-services repo and the balance sheet balances in the base case. So I'm done, right?**

Not yet. The 3-statement-model skill has a final review that comes before a model counts as complete, and it has five items. If the model has scenarios, toggle through all of them and confirm the checks pass in each one. Go through every #REF!, #DIV/0!, #VALUE! and #NAME? error and either resolve it or document it. Search for placeholder values to confirm that all input cells are populated. Verify that units are consistent across all tabs. Finally, save a clean version before making any further modifications.